`text`, `image`, `tool_use`, `tool_result` and `document` are the message content blocks that accept a `cache_control` breakpoint in the Claude API. System text blocks and tool definitions accept one too, so the marker can go on any content block. A breakpoint marks the end of a prefix for prompt caching, and a single request may contain no more than 4 of them.

```json
{"type": "text", "text": "<reference material>", "cache_control": {"type": "ephemeral"}}
```